The WebMCP Evaluator build plan is the output of WebMCP Evaluator, a Claude marketplace plugin that reviews one public HTTPS page for readiness for AI agents. The plan has three parts. "Registered tools" covers the WebMCP tools that the page already registers. "Recommended tools" covers the tools to add. The "Do-not-expose list" covers actions that agents must not be given.